**Is there a separate URL for refreshing in Claude Platform OAuth?**

No. In this beta service, the token endpoint handles both grants, and `grant_type` selects between them. Both need client authentication: `client_id`, `client_assertion_type`, and `client_assertion`, a JWT from your identity provider. A confidential client can send `client_secret` in place of the two assertion parameters.

```bash
curl https://auth.claude.com/v1/oauth/token \
  -H "Content-Type: application/x-www-form-urlencoded" \
  -d grant_type=refresh_token \
  --data-urlencode "refresh_token=$REFRESH_TOKEN" \
  --data-urlencode "client_id=$CLIENT_ID" \
  -d client_assertion_type=urn:ietf:params:oauth:client-assertion-type:jwt-bearer \
  --data-urlencode "client_assertion=$CLIENT_ASSERTION"
```

To exchange an authorization code instead, set `grant_type=authorization_code` and replace `refresh_token` with three parameters: `code` from the callback, the PKCE `code_verifier`, and the same `redirect_uri` that you sent in the authorization request.